**Resolving two Projects with the same name after an import**

Importing a Project whose name matches an existing one produces a duplicate. In third-party (3P) deployments of Claude Desktop, users gained a way on 2026-09-02 to fold the imported sessions into their own Project and get rid of the extra one. Version 1.44121.1 made this merge available in two places: on the Projects page, and during import in a wizard step called Duplicates.